**With Linked billing on Claude Platform, how do I say which customer a charge belongs to?**

And if we don't use Linked billing, does rolling out profiles touch our invoice?

**Answer:** You identify the customer to bill with their user profile. That is the record you create once for each end customer, whose `uprof_` ID you send on every Claude API request made for them. Under Linked billing the same profile does this extra job alongside letting Anthropic tell that customer's traffic apart from the rest.

On your second question, no. User profiles by themselves leave billing and pricing unchanged. The billing role exists only when you use Linked billing.